# Code review: adding an S3 file store to self-hosted Claude Managed Agents on Kubernetes

The change below enables the Files API, in preview on self-hosted Claude Managed Agents, by naming a file store in the server values file. The file store is the bucket that holds file contents. The deployment uses the chart's default memory.

```yaml
server:
  config:
    files:
      store: {backend: s3, s3: {bucket: <bucket>}}
```

The author's description reads: "The server's workload identity can get, put, and delete objects. Staging runs on a copy of the production database and will share this bucket. The database backup covers recovery."

**Comment 1: the store value is missing `region`.** The location, `server.config.files.store`, is right, but the S3 form names both bucket and region. Google Cloud Storage takes `{backend: gcs, gcs: {bucket: <bucket>}}`, and Azure takes `{backend: azure, azure: {account: <account>, container: <container>}}`.

**Comment 2: add 1 GiB of memory.** From the chart's default, the corrected block is:

```yaml
server:
  resources:
    requests: {memory: 2560Mi}
    limits: {memory: 7Gi}
  config:
    files:
      store: {backend: s3, s3: {bucket: <bucket>, region: <region>}}
```

**Comment 3: two permissions are absent.** On Amazon S3 the identity must also list objects and abort multipart uploads. The equivalents elsewhere are roles: Storage Object User on Google Cloud Storage and Storage Blob Data Contributor on Azure Blob Storage.

**Comment 4: staging must not share the bucket.** A server on a copy of the database can delete production's files. Grant access to this deployment only.

**Comment 5: the recovery plan has a gap.** File contents are not part of a database backup, and the server leaves them unencrypted. Please add a backup of the store and encrypt it yourselves.